Two scripts sit side by side in the sandbox of a school timetable agent, and their errors look inconsistent. One is refused no matter whose key it carries, while the other is refused only with the key from a partner company.

The pattern makes sense under the rules of Claude Managed Agents (beta) for cloud sandboxes with `limited` networking. Whether a Claude API call from such a sandbox fails depends on two things: what the call does, and which Claude organization owns its API key. Some calls, such as deleting a memory store, fail with a key from any organization. Others, such as reading a session, fail only when the key belongs to an organization other than the one running the session.

For each script, the developer should note both the operation and the key's owner, then move the affected calls out of the sandbox.